**Picking work back up after a limit is lifted**

A data analyst's long Slack thread with Claude stalled yesterday on a usage cap. This morning her admin writes that the cap has been raised. She is about to open a new conversation and retype the whole request.

With Claude Tag, Claude's presence in Slack, the way to retry is to mention Claude in the same thread, for example `@Claude please try again`. That step applies to all three usage caps:

* a Claude Tag spend limit, set for the organization or one channel, once an admin raises it at `claude.ai/admin-settings/usage/claude-tag`
* an individual extra usage limit in a one-to-one DM
* the organization's extra usage limit

The two extra usage limits clear when a claude.ai organization owner raises them under **Usage** in the admin settings, or when they reset at the start of the next usage period.